Rosa runs a commercial cleaning company and wants a list of new businesses to pitch. She worries that dozens of names will land in her customer database before she has looked at any of them.

The lead-finder skill in Anthropic's Small Business plugin, kept in the anthropics/knowledge-work-plugins repository on GitHub, fixes the order in its output template: "Chat summary first, XLSX second, CRM write only after approval." Rosa first gets a summary in the conversation showing the top prospects. The full list follows as an XLSX spreadsheet with every column. Records go into her CRM, the system where she tracks customers and contacts, only after she gives an explicit yes. The template's reason for that last gate is that a bad bulk import takes hours to unwind and an owner has no way to preview it.